A freelance developer named Tobias is building a scheduling tool for a chain of yoga studios. One button looks up an instructor and then creates a Zoom meeting. In testing, the lookup succeeds and the meeting creation fails, leaving the job half done.

The Authorization Patterns reference in the partner-built Zoom plugin for Claude (repository anthropics/knowledge-work-plugins) addresses this kind of failure. It points out that when multiple Zoom API calls are chained, each step may require different scopes and permissions. A scope is a named permission carried by an OAuth access token, such as `user:read` or `meeting:write`. A token that is sufficient for the first call is therefore not necessarily sufficient for the second.

For that reason the reference provides patterns for validating authorization at each step before proceeding. These are patterns for the developer's own backend, so Tobias adds a check ahead of each call in his chain.